The current Claude tokenizer was introduced with Claude Opus 4.7. On this tokenizer, 1M tokens corresponds to roughly 555k words, or about 2.5M Unicode characters. Models that came before Claude Opus 4.7 fit more text into the same token count, about 750k words per 1M tokens. All of these figures are approximations.